**The client can't open the sign-in page**

Tomás builds a Model Context Protocol (MCP) server for a calendar service. One tool needs the user to authorize access on a third-party site, but a tester's application only knows how to show forms. He wonders whether to send the link anyway.

He shouldn't. Elicitation, the MCP feature through which a server asks the user for input mid-request, has two modes: form mode and URL mode. In protocol version `2026-07-28`, clients declare their supported modes in each request, and servers must not use any other mode. The tester's client sends this in `_meta`:

```json
"io.modelcontextprotocol/clientCapabilities": {
  "elicitation": {}
}
```

An empty object declares form mode only, while `{ "form": {}, "url": {} }` declares both. Because URL mode is missing here, Tomás's server should return a `MissingRequiredClientCapabilityError`. The same error applies whenever the needed mode, form or URL, wasn't declared.